**List of valid effort values for an agent in Claude Managed Agents? I thought it stopped at `high`.**

It goes two steps further. The `effort` field takes one of five level strings: `low`, `medium`, `high`, `xhigh` or `max`. In Claude Managed Agents, which is in beta, the field lives inside the agent's `model` object, so `model` has to be passed as an object and not as a bare ID string. This value runs an agent on `claude-opus-5-6` at high effort:

```json
{"id": "claude-opus-5-6", "effort": "high"}
```

Besides the string, `effort` accepts an object such as `{"type": "high"}`, so the following is also valid:

```json
{"id": "claude-opus-5-6", "effort": {"type": "high"}}
```

The object shape is the one you see in the response when an agent is created, for example `"effort": { "type": "medium" }`.